**Defining a new access level for a group**

Suppose a Claude Enterprise organization wants its engineers to have their own mix of features, admin permissions, connectors, and models. The result is a named bundle, for example "Developer," attached to the chosen groups. An admin names it, picks the groups, sets each of those four areas, and finishes with "Save role." This bundle is a custom role, it takes effect for members whose role is "Custom," and it is begun by clicking "Add role" in Organization settings > Roles.